Whether lower-confidence sources are acceptable is a lawyer's decision, so thin results from the configured legal research tool should end in a question rather than a quiet fallback. Claude is instructed to report the results, halt, and let the user choose among a broader query, another research tool, a web search whose results carry `[web search — verify]`, or flagging the point as unverified and stopping. Model knowledge and web search are not used unasked. Anthropic's diligence-issue-extraction skill, in the corporate-legal plugin of claude-for-legal, calls this rule "no silent supplement".